**quote-build and specs without a source reference**

The `quote-build` skill in Anthropic's Claude for Manufacturing plugin prices make-to-order jobs from an intake form, along with comparable prior jobs and cost history. If a spec on that form has no source reference, the skill tells Claude to block that spec. The reason it gives is: "An unsourced tolerance is an inference, and inferences get priced and then committed to contractually."